A mobile developer named Hana keeps three git worktrees of one repository: one for a release, one for a bug fix and one for experiments. Yesterday she worked in the bug-fix worktree in a Claude Code conversation that she called `crash-fix`. Today her terminal is in the release worktree, and her habit is to change folders before resuming anything.

Claude Code's resume by name makes that step unnecessary. Names resolve across the current repository and its worktrees, and an exact match resumes directly even when the session lives in a different worktree. From her shell she runs:

```bash
claude --resume crash-fix
```

Inside an active session, `/resume crash-fix` does the same. The direct resume depends on an exact match. An ambiguous name opens the session picker with `claude --resume <name>` and produces an error with `/resume <name>`.